The settings file of an aquarium-care chatbot has two slots for its model: a "pinned" name used in production and a "friendly" name used in testing. The pinned slot holds `claude-sonnet-4-20250514`, the Claude Sonnet 4 ID that ends in a date. Upgrading to Claude Sonnet 5.6, the developer wonders what belongs in each slot.

One value fills both on the Claude API: `claude-sonnet-5-6`. This ID is fixed. It has no date suffix, and there is no separate alias, meaning no second name for the model. The developer can merge the slots and pass the ID directly, as in this Python SDK call:

```python
client = anthropic.Anthropic()

response = client.messages.create(
    model="claude-sonnet-5-6",
    max_tokens=4096,
    messages=[{"role": "user", "content": "Why is my tank water cloudy?"}],
)
```

Changing the ID is only one step from Claude Sonnet 4, since thinking budgets, sampling parameters, prefill and forced tool use return errors on Claude Sonnet 5.6.